**Six ways to act on Zoom Mail threads**

Six of the 41 endpoint operations in the Zoom Mail API inventory deal with email threads. With them an application can list a mailbox's threads, get one thread, delete one, update one, move one to the TRASH folder, and move one back out of it. Every one of these paths begins with `/emails/mailboxes/{email}/threads`. The inventory, kept in the Zoom plugin's rest-api skill in anthropics/knowledge-work-plugins, groups the six under the tag named Threads.